A food-delivery startup hosts its backend in São Paulo and wants Claude to summarize restaurant reviews. The developer searches for a South American routing option and finds none.

That is expected. Claude in Amazon Bedrock is available for the Messages API in 27 AWS regions, and every one of them supports the global endpoint type, which routes dynamically across all available regions with no pricing premium. Ten regions offer global and nothing else:

- `af-south-1` (Cape Town)
- `ap-northeast-2` (Seoul)
- `ap-south-1` (Mumbai)
- `ap-south-2` (Hyderabad)
- `ap-southeast-1` (Singapore)
- `ap-southeast-3` (Jakarta)
- `ca-west-1` (Calgary)
- `il-central-1` (Tel Aviv)
- `me-central-1` (UAE)
- `sa-east-1` (São Paulo)

São Paulo is among them, so the startup uses global routing. These ten regions list neither a US, EU, JP or AU inference profile nor direct single-region routing.